**Claude Code said it removed invisible characters after I hit Enter. Did my prompt go through or not?**

The wording of the notice and the state of the input box tell you. Claude Code removes Unicode characters your terminal doesn't draw, such as zero-width spaces, and then either sends the cleaned prompt or hands it back.

- With `Removed 3 invisible characters from your prompt`, an empty input box means the cleaned prompt was sent. If your text is still in the box, it wasn't sent, so press Enter again.
- With `Removed 3 invisible characters · review your prompt · enter to send`, nothing went out. Read the cleaned prompt, then press Enter to send it as displayed.